Rather than remind every teammate to turn on encryption when connecting to the database behind Claude apps gateway, Jonas wants the server itself to refuse unencrypted sessions. The gateway is the private endpoint through which his team's Claude Code sessions reach Amazon Bedrock, and it keeps session state in Amazon RDS for PostgreSQL.

An RDS parameter group does this. In Anthropic's AWS example, the group uses family `postgres16` and sets `rds.force_ssl=1`, so Postgres rejects plaintext connections:

```bash
PG_VERSION=16
PG_FAMILY="postgres${PG_VERSION}"
aws rds create-db-parameter-group --db-parameter-group-name claude-gateway-db \
  --db-parameter-group-family "$PG_FAMILY" \
  --description "Claude gateway - require TLS on every connection"
aws rds modify-db-parameter-group --db-parameter-group-name claude-gateway-db \
  --parameters "ParameterName=rds.force_ssl,ParameterValue=1,ApplyMethod=immediate"
```

Jonas creates the group before the database, then passes `--db-parameter-group-name claude-gateway-db` to `aws rds create-db-instance`. The configuration is a working example for customer-managed infrastructure and is not a supported production deployment.